**Q: Claude Code shows a greyed-out line, "Not run · auto mode's check had no usable answer". So the classifier decided my command was dangerous? I can't find it under Recently blocked either.**

No, the classifier didn't judge it at all. A dim `Not run · auto mode's check had no usable answer` row means Claude Code blocked the call without a verdict from auto mode's classifier. Text reporting a problem with the classifier itself, such as `Auto mode could not evaluate this action`, means the same thing.

An action in this state has no row on the **Recently blocked** tab of `/permissions`, so you can't approve it there. For a `Not run` row, press `Ctrl+O` to read the full message.